**The Owner restored access, but the laptop still refuses**

After phone access to local coding sessions was cut off and later allowed again, Farid, a game developer, waited for his tablet to pick his session back up. Nothing happened. When he tried by hand, he got `Remote Control is disabled by your organization's policy`.

Remote Control, the Claude Code feature that connects claude.ai/code or the Claude mobile app to a local session, never reconnects on its own after "Remote Control was turned off by your organization's policy". Once the organization allows it again, run `/remote-control` inside the session, or run this in the shell:

```bash
claude remote-control
```

Both commands can fail with the "disabled" message until Claude Code on that machine has fetched the changed policy. An open session fetches it about once an hour, so Farid should try again later.